**From what went wrong to the code that reports it**

A plugin's content scan on Claude Platform can end in an error for three reasons unrelated to compliance and for one tied to it. An archive that was refused or unprocessable shows up in the Plugins API as `scan_invalid_archive`. An unfinished scan, or one whose result has since gone, is `scan_did_not_finish`. A scan that could not run, or whose result cannot be had right now, is `scan_unavailable`. When a compliance configuration stopped the scan, the value is `null`. Each appears as `reason` in the `content_scan` object beside `status` `errored`, hyphenated if the request sends the `ce-plugins-2026-09-01` beta.